Each novelist on a manuscript-feedback platform has an account, yet every request that the TypeScript backend sends to Claude looks anonymous. The developer's stopgap is to paste the writer's account number into the message text.

The Claude API has user profiles for attaching a user to a request. In the TypeScript SDK they live in the `client.userProfiles` namespace, which is non-beta. It has three calls: `client.userProfiles.create(...)`, `client.userProfiles.retrieve(id)` and `client.userProfiles.list()`. The backend obtains the novelist's profile through one of them and passes the returned profile id as `user_profile_id` on `client.messages.create`:

```typescript
const response = await client.messages.create({
  model: "claude-opus-5-6",
  max_tokens: 16000,
  user_profile_id: profileId, // id returned by client.userProfiles
  messages: [{ role: "user", content: "Give feedback on my opening chapter." }],
});
```

With the id in its own request field, the account number comes out of the message text.